Anthropic Sandbox Runtime (srt) on macOS taps into the system sandbox violation log store. From it come real-time notifications with detailed information about what a sandboxed process attempted and why the attempt was blocked. Claude Code uses this same mechanism for violation detection. The following command shows sandbox violations live:

```bash
log stream --predicate 'process == "sandbox-exec"' --style syslog
```